**Briefing: an Anthropic sales rep's agent fleet in Japan**

*The article.* On October 16, 2026, Anthropic published "How an Anthropic BDR in Japan runs his day with Claude Managed Agents" by Shahboz Ibragimov, a business development representative (BDR) on Anthropic's Japan team. It describes how he clears his inbound queue and drafts bilingual customer emails with Claude Managed Agents and Claude Tag.

*The starting point.* By his account, routing and qualifying leads and then writing emails in Japanese or English used to take a couple of hours every morning. Updates to the CRM came in the time left over and often ran a day or more behind. At the time of writing, agents prepared most of that work before his day began, and his part was to review it.

*The fleet.* Five scheduled agents, named Furiwake, Sabaki, Henji, Shoudan and Nokori, do the routine work, and a sixth agent coordinates them. Together they are the Nakama, meaning "the crew," or more literally the companions you work with. The names are Japanese because the agents work mostly in Japanese. Each has one clear job, which Ibragimov says keeps an agent easy to reason about and to track, especially when something is off.

*The platform.* The fleet runs on Claude Managed Agents (beta), Anthropic's managed agent infrastructure on the Claude Platform. Ibragimov moved there because he wanted to define each agent once, in one place, and see every change he had made to it. In his earlier setup the same skill was edited from many different conversations. Sharing it with teammates meant sending a zip file of skills and Markdown files, which they had to upload to Claude and then answer setup questions before anything worked.